Dana manages the office for a small residential brokerage. She spends her afternoons on paperwork that follows each sale, and she already uses Claude for other work. She wants to know whether anything connects Claude to real estate back-office work specifically.

The Claude marketplace on claude.com lists a plugin called BoldTrail BackOffice. Its listing describes it as a way to simplify real estate transactions and automate back-office tasks, and calls it "built for faster, smarter workflow." That phrase is the listing's own description of the plugin.

Dana can find it at https://claude.com/marketplace/plugins/boldtrail-backoffice. The page carries an "Add to Claude" link, which opens in a new tab, along with a list of the plugin's tools, such as `create_transaction` and `add_transaction_checklist`.